**What does the Adaption plugin for Claude actually do?**

Adaption is a plugin listed in the Claude marketplace. It connects Claude to your Adaption account so that you can prepare training data and fine-tune models from inside a conversation. On the data side, it covers importing, adapting, augmenting, translating and generating datasets. On the training side, it lets you launch training runs and then monitor them. The work therefore runs from bringing in or creating data through to watching a fine-tuning run progress, and you request each step from Claude in the chat.